**Q: I juggle several git worktrees of one repo and use Claude Code in VS Code. Did version 2.1.94 bring anything for that setup?**

Two changes in Claude Code 2.1.94 apply. First, `--resume` was improved to resume sessions from other worktrees of the same repository directly, where it used to print a `cd` command instead. The improvement concerns worktrees of the same repository. Second, the VS Code integration gained a warning banner that appears when `settings.json` files fail to parse. The banner exists so that users know their permission rules are not being applied.